During code review at a subtitle-translation company, a reviewer rejects a change that sets the model to `claude-opus-5-6`. Her comment says that a name without a date could start pointing to something else, and asks for the version with a date on the end.

The change is safe as written. Each Claude model ID is a pinned snapshot, a fixed version of the model, and that includes the dateless IDs in use since the 4.6 generation. `claude-opus-5-6` is itself the snapshot of Claude Opus 5.6, and its Claude API alias is the same string repeated.

The reviewer's instinct comes from older naming. For models released before the 4.6 generation, the Claude API alias is a convenience pointer, and it resolves to a separate dated ID. That two-name arrangement does not apply to dateless IDs.